A data engineer, Sofia, is designing a warehouse table to hold each workspace's traffic caps. She needs to know what one row represents and which columns to create.

The Claude API's List Workspace Rate Limits endpoint returns a `data` array of WorkspaceRateLimit entries. By default there is one entry per group with at least one workspace-level override. With `include_inherited` set to `true`, there is one entry per group the workspace can see that has organization-level limits.

Each entry has six fields:

- `type`, always `workspace_rate_limit`
- `group`, the rate-limit group that the limits apply to
- `limits`, the workspace's limiter values for that group
- `models`, the model names covered, or `null` when `group.type` is not `"model_group"`
- `rate_limit_id`, the `id` of the organization's RateLimit entry
- `workspace_id`, the ID of the Workspace

Sofia makes one row per entry and puts `limits`, which is an array, in a child table.